**Q: My app needs to send commands on a user's behalf, see what devices they have, and control recording on an engagement in Zoom Contact Center. What permissions cover that?**

Those three tasks make up the Call Control group in the granular scopes reference of the Zoom plugin, found in Anthropic's knowledge-work-plugins repository. Each endpoint has its own OAuth scope, with a different action and resource. Command control of a user needs `contact_center:write:user_control:admin`. Listing a user's devices needs `contact_center:read:user_device:admin`. Controlling an engagement's recording needs `contact_center:update:engagement_recording_control:admin`. An app that does all three needs all three scopes.